**Resetting from Claude's limit-reached message**

A user who hits a usage limit in Claude and has an unused offer to restore usage doesn't need to open Settings > Usage, because the message announcing the limit carries the same control. That control is the "Reset for free" button, and it applies a limit reset, which eligible plans are given on occasion. Claude Code in the terminal or IDE currently lacks this button, so redemption happens in a browser, Claude Desktop, or the mobile apps.